Expenses, journals, purchase orders and worksheets each have a line tool that Claude can be given for a Hive workspace: `addExpenseLine`, `addJournalLine`, `addPurchaseOrderLine` and `addWorksheetLine`, with `adjustWorksheetLine` as a second worksheet tool. Finance work is also covered by `addFinanceRecordNote`, `activateFinanceSourceConnection` and `activateFinanceRetainerAgreement`. These finance-related tools are listed for the Hive plugin in the Claude marketplace.